**Q: I assumed I'd have to upgrade to a paid iubenda subscription before using their plugin in Claude. Is that so?**

No upgrade is needed for the plugin to work. The iubenda plugin for Claude, listed in the Claude marketplace as "iubenda: Privacy policy & cookie banner", works with every iubenda plan, and that includes the free one. The listing's exact words are: "Works with every iubenda plan, including the free one."

Someone on iubenda's free plan can therefore add the plugin to Claude, just as someone on any other iubenda plan can. The plugin is for handling a website's privacy compliance by asking Claude.